# Three assumptions about `paused` that don't hold

Operators of a self-hosted Claude Managed Agents server can pause an agent to interrupt its sessions and refuse new work. The agent's `status.type` moves from `pausing` to `paused`. Three conclusions drawn from that status are unsafe.

### "No process from this agent is alive."

Background processes continue until the session's container or pod ends. If the worker runs outside a container or pod, they can go on running after the worker itself has ended. Look at what still runs, and stop the sandbox.

### "The session history shows everything the tools did."

History and reality can differ in several ways:

- An MCP or custom tool call that was already sent can finish, although the history records it as interrupted.
- Your own application can begin a custom tool call after the agent reaches `paused`.
- MCP tool listings can be retried.
- Web searches and web fetches can run and leave no entry in the history.

For MCP and custom calls, stop your application and consult the records kept by the tool. For listings and web tools, the tool's own records are again the place to check.

### "The pause stays until someone lifts it."

A database restore can remove it. When the server's database is restored from a backup, any pause request or forced stop newer than that backup is lost, so the affected agents can work again. Suppose a backup is taken in the morning, an agent is paused at noon, and the morning backup is restored in the evening. The noon pause is gone, because it is newer than the backup.